Marcus, a site reliability engineer, already has a script that prints fresh authentication headers for the team's telemetry collector. He needs to know where to tell Claude Code about it and how to change how often it runs.

The setting is `otelHeadersHelper`, which generates the headers Claude Code sends with OpenTelemetry exports over `http/protobuf` or `http/json`. It is unset by default. Its value is a string, either an executable path or a shell command line:

```json
{
  "otelHeadersHelper": "/bin/generate_otel_headers.sh"
}
```

Any settings file accepts it: user (`~/.claude/settings.json`), project (`.claude/settings.json`), local (`.claude/settings.local.json`), or the managed settings an organization deploys. The timing is controlled separately. Marcus sets the refresh interval with the environment variable `CLAUDE_CODE_OTEL_HEADERS_HELPER_DEBOUNCE_MS`. His script's stdout must be a JSON object of string header values.